**Q: Engineering plugin, system-design skill: what process does it follow?**

It sets out a framework of five numbered steps. The system-design skill, part of the Engineering plugin in Anthropic's anthropics/knowledge-work-plugins repository, orders them like this:

1. Requirements Gathering
2. High-Level Design
3. Deep Dive
4. Scale and Reliability
5. Trade-off Analysis

The sequence begins with what the system must do and the constraints on it. It then moves to the overall shape, including components and data flow, and from there into details such as the data model and caching strategy. Load, failover and monitoring come fourth. The fifth step makes the trade-offs of each decision explicit.